`search_wiley_fulltext` and `getUsageLimit` are the names of two tools that Claude gains through a single connector in the Claude marketplace. Both belong to Wiley Scholar Gateway, whose listing describes grounding Claude's responses in peer-reviewed sources with verifiable citations. These two entries make up the whole tool list shown for the connector.